A worker that wakes only on webhooks should clear whatever work is queued for its self-hosted Claude Managed Agents environment and then finish. That calls for three behaviors from the Python SDK's work poller: quit once nothing remains, avoid blocking while it polls, and leave stopping to the item handler, since `handle_item` already force-stops the item it services. The arguments to `client.beta.environments.work.poller()` that produce these behaviors, in the same order, are `drain=True`, `block_ms=None` and `auto_stop=False`.